`${CLAUDE_PLUGIN_ROOT}` is what plugin-dev's mcp-integration skill recommends for paths in a Claude Code plugin's Model Context Protocol (MCP) configuration. The skill says to use it for portable paths and for all file references, and it warns against hardcoding absolute paths. Its `.mcp.json` example applies it to both the executable and a config file:

```json
{
  "database-tools": {
    "command": "${CLAUDE_PLUGIN_ROOT}/servers/db-server",
    "args": ["--config", "${CLAUDE_PLUGIN_ROOT}/config.json"],
    "env": {
      "DB_URL": "${DB_URL}"
    }
  }
}
```